Supported models for scheduled deployments, the Claude Managed Agents beta feature that runs an agent on a cron schedule, number twenty and span five name families.

- Fable: `claude-fable-5-2`, `claude-fable-5-1`, `claude-fable-5`
- Mythos: `claude-mythos-5-2`, `claude-mythos-5-1`, `claude-mythos-5`, `claude-mythos-preview`
- Opus: `claude-opus-5-6`, `claude-opus-5-5`, `claude-opus-5`, `claude-opus-4-8`, `claude-opus-4-7`, `claude-opus-4-6`, `claude-opus-4-5-20251101`
- Sonnet: `claude-sonnet-5-6`, `claude-sonnet-5-5`, `claude-sonnet-5`, `claude-sonnet-4-6`
- Haiku: `claude-haiku-5-5`, `claude-haiku-4-5-20251001`

Only two of these IDs carry a date suffix: `claude-opus-4-5-20251101` and `claude-haiku-4-5-20251001`.